**No sound from a mod in a Desktop app cloud session**

When a Claude Code mod should play a clip and you hear nothing in a cloud session in the Code tab of the Desktop app, look at the session's title bar first. A speaker button shows up there only once a clip has reached the app. If it's crossed out, selecting it enables sound, and the clip needs to be triggered a second time. This check applies to audio that mods start through `$.audio.play`.